During setup, Claude for Manufacturing needs to know which time zone each data source uses, how the plant's shifts run, where the production day begins and ends, how activity that crosses midnight is attributed, and what counts as planned production time. An offset self-check follows these questions. Anthropic's plugin collects all of this in group 4 of its onboarding interview, time configuration, documented in `time-config.md`.